**Worked example: finding material for a Unity video session**

A developer is building a Unity app with a custom Zoom video session and wants to know how joining a session is structured. She opens the partner-built Zoom plugin in the anthropics/knowledge-work-plugins GitHub repository and finds the `zoom-video-sdk-unity` skill.

Her first check is the frontmatter, the metadata at the top of the skill's `SKILL.md`. It marks the skill `user-invocable: false` and lists five trigger phrases: "video sdk unity", "zoom unity sdk", "unity custom video", "unity video session" and "unity video wrapper". The phrase "unity video session" matches her project closely.

Next she follows the skill's numbered "Start Here" list. It opens with `unity.md`, and then come two concept files, `concepts/lifecycle-workflow.md` and `concepts/architecture.md`. The file she was looking for, `examples/session-join-pattern.md`, is fourth. High-level scenarios follow it, and then three reference files: a Unity reference map, a file on environment variables, and a file on versioning and compatibility. The ninth and last item is `troubleshooting/common-issues.md`.

For material beyond those nine files, she turns to the three key sources that the skill names. The Zoom Video SDK Unity docs are at https://developers.zoom.us/docs/video-sdk/unity/, and the API reference is at https://marketplacefront.zoom.us/sdk/custom/unity/index.html. The third is the broader guide, the parent Video SDK `SKILL.md`, which the skill gives by the relative path `../SKILL.md`.